Harvey's drafting feature produces a first draft of any legal document, according to the product's Claude Marketplace listing, which gives a contract, brief, memo, or filing as examples. The listing says Harvey draws from the firm's precedents and adapts the draft to the matter at hand, "so lawyers start with something real." Harvey is a legal AI platform powered by Claude.